# How to Perform the Signaling Handshake in the Zoom Plugin's RTMS Bot Example

RTMS stands for Real-Time Media Streams, and the Zoom plugin in `anthropics/knowledge-work-plugins` has an example bot that reads meeting media through it. Before any media flows, the bot authenticates on a signaling WebSocket inside the function `connectSignalingSocket(signalingUrl, sessionKey)`. Both arguments come from the `meeting.rtms_started` webhook payload.

1. **Open the socket and start a timer.** If no handshake response arrives within `config.connection_timeout_ms`, the timer closes the socket and rejects with "Signaling connection timeout".

2. **Sign and send on `open`.** Join `Date.now()` and the session key with a colon, compute an HMAC-SHA256 keyed with `WEBHOOK_SECRET_TOKEN`, and encode the digest as hex. The handshake goes out immediately, inside the `open` handler:

```javascript
ws.on('open', () => {
    const timestamp = Date.now();
    const message = `${timestamp}:${sessionKey}`;
    const signature = crypto
        .createHmac('sha256', WEBHOOK_SECRET_TOKEN)
        .update(message)
        .digest('hex');

    ws.send(JSON.stringify({
        type: 'handshake',
        timestamp,
        signature
    }));
});
```

3. **Handle socket failures.** The `error` and `close` events each clear the timer and reject the attempt, and the `close` rejection reports the code and reason:

```javascript
ws.on('close', (code, reason) => {
    clearTimeout(timeoutId);
    reject(new Error(`Connection closed: ${code} ${reason}`));
});
```

4. **Wrap the attempt in a retry loop.** `connectSignalingWithRetry(signalingUrl, sessionKey)` calls `connectSignalingSocket` at most `config.connection_max_attempts` times. Between tries it sleeps for `config.connection_retry_delay_ms`, a delay that stays the same each time and is skipped after the final try:

```javascript
if (attempt < config.connection_max_attempts) {
    const delay = config.connection_retry_delay_ms;
    await sleep(delay);
}
```

When every try has failed, the function throws an error stating that the signaling WebSocket could not connect after that number of attempts.